**Is it safe to save the concatenated deltas as the agent's answer?**

*My app joins up the `event_delta` text from a Claude Managed Agents stream and writes the result to our database. It has matched the real reply in every test so far. Any reason to change it?*

Yes, save the buffered `agent.message` instead. Event deltas, a beta feature that previews the agent's text while the model is still generating it, are best effort. When the server is under load, it might shed deltas for an event. You then get a contiguous prefix of the text, followed by no more deltas for that event, so your joined string would be missing its ending. The buffered `agent.message` still arrives complete. Display the accumulated preview, never treat it as final, and replace it with the buffered event when that arrives.